Claude Platform's Access Transparency looks at one party only: Anthropic personnel who view an organization's covered content, logged as `anthropic_access` activities. What the organization does itself is not part of the feature. Its API calls, its admin actions and its reads of the Compliance API are instead covered by the standard event types of the Compliance API Activity Feed.